Coming back from lunch, a service owner finds that production rolled back while she was away. She needs two answers quickly: what the automation already did, and what is left for a person to decide.

The `intent.md` finding that Claude writes as monitoring agent in Stage 6 (Maintain) of the AI-native SDLC playbook has a heading for each. In the playbook's example, a release set a status panel's 60-second cache to zero and 5xx errors spiked. The agent's write-up ends:

```markdown
## Action already taken
Ran the rollback-deploy runbook at 14:02. It reported version 8c41d07 live again at 14:04.
## Open questions
Who asked for live status, and is 60 seconds too slow for them?
```

The rollback-deploy runbook had been approved in advance, so the agent was allowed to trigger it. The product question about how fresh status must be is something the agent could not settle, so it is listed for triage.